Nadia runs communications for a design studio and keeps a folder of brand rules on her laptop. She wants Claude to follow them whenever she asks for a client deck, and she wonders what shape the folder must take before Claude will accept it.

Her folder is a custom skill: a directory holding a `SKILL.md` file of instructions, plus optional scripts and reference files, that Claude loads when a task matches its description. She uploads it to Claude as a ZIP file with the skill directory itself at the top level:

```
my-skill.zip
└── my-skill/
    ├── SKILL.md
    └── scripts/
```

One check comes before any zipping. The directory name has to match the `name` field in the frontmatter of `SKILL.md`. If her frontmatter says `name: brand-guidelines`, the folder must be called `brand-guidelines`, and that folder is what sits at the top of the archive.